**What do you actually get with RPG Maker Helper by oasis-b?**

One skill and five commands. The skill is called `rpg-maker-helper`, and it applies when someone is working on an RPG Maker MV or MZ game. The five commands each handle a specific job:

- `/bug-hunt` finds bugs and explains how to fix each one in the editor.
- `/explain-map` walks through one map.
- `/plugin-audit` checks plugin order and conflicts.
- `/trace` follows a switch, variable, item or quest through the whole game.
- `/world-map` draws the maps and their connections as a diagram.

RPG Maker Helper is a read-only plugin in the Claude marketplace.